**Q: If ip-legal can't find any lawyer for the company we're about to send a cease-and-desist to, I figure that check just came up empty and tells us nothing. Right?**

Not according to the `/ip-legal:cease-desist` skill in Anthropic's claude-for-legal repository, which treats "No counsel on file" as itself a data point. Its counterparty diligence looks for known outside IP counsel, including the firm and the lead partner if prior filings identify one. Alongside that, it includes a quick PACER / Court Listener pass for prior IP litigation as plaintiff or defendant, because a repeat litigant, or a counterparty quick to file declaratory-judgment (DJ) actions, changes the calculus. The skill also flags any prior cease-and-desist campaigns in the industry.